**When the Default environment isn't enough**

The **Default** cloud environment in Claude Code has **Limited** network access, no environment variables, and no setup script. Configure a cloud environment when a cloud session needs more than that. Three situations call for it:

- Claude needs to reach domains outside the default allowlist.
- Claude needs environment variables set for its sessions.
- Claude needs dependencies installed before it starts working.